Ingrid writes internal documentation. She has long guides, sample files and a couple of shell scripts on three topics, and she has been asked to package this knowledge in a Claude Code plugin.

Her case resembles enterprise-devops, the sample plugin in the advanced example of the plugin-structure skill (plugin-dev plugin, Anthropic's anthropics/claude-plugins-official repository). It gives each skill its own directory under `skills/`: kubernetes-ops, terraform-iac and ci-cd-pipelines. All three contain a `SKILL.md` file and a `references/` folder.

The remaining folders appear only in some skills. kubernetes-ops has `examples/` (such as basic-deployment.yaml) and `scripts/` (validate-manifest.sh and health-check.sh). terraform-iac has `examples/` but no scripts, and ci-cd-pipelines has neither. The sample's manifest, `plugin.json`, has no `skills` field at all. Ingrid can make one directory per topic and put her long guides in `references/`.